The general counsel of a furniture maker has just changed how much her team may approve without her sign-off. She would like her AI setup to reflect the change, but she has no wish to open a file and hunt for the right paragraph.

With the ip-legal plugin from Anthropic's claude-for-legal repository, she can ask in plain words. The plugin keeps her positions in a practice profile, a document written by its cold-start-interview skill. The closing note in that skill says users can always say something like "update my playbook to prefer X" or "change my approval threshold to Y," and the relevant skill will write the change.

She would replace Y with her new threshold and send the sentence. The note presents this as one of the ways the profile gets better with use, alongside re-interviewing one part or editing the config file directly.